Hybrid search, which merges results from a vector index and a BM25 index, can work well overall and still order results poorly. In Claude Academy's Vertex AI course, a search for "what did the eng team do with INC-2023-Q4-011?" should favor the Software Engineering chunk, which names the engineering team and that incident. The Cybersecurity chunk came out on top anyway when only hybrid search was used. The course's remedy for this kind of misordering is to have Claude reorder the merged results, a technique called re-ranking.